Community Moderators in the Model Context Protocol (MCP) project monitor community channels such as Discord and GitHub Discussions for adherence to the Code of Conduct. They handle Code of Conduct incident reports, including initial triage and response, and they escalate serious or complex incidents to Core Maintainers. Moderators also coordinate with each other so that enforcement is consistent, document their moderation actions, and keep incident details confidential. These duties are listed in SEP-2148, the MCP Contributor Ladder created on 2026-01-15, which is Final and preserved as a historical record.